A company that runs Claude in several places may want one way to filter the hosts its web tools visit. Microsoft Foundry, Claude Platform on AWS, the Claude API and both Claude Models on Google Cloud offerings (Google managed and Anthropic managed) all list domain filtering for `web_search` and `web_fetch` as Available, for all models, through one API. The route common to those five platforms is `allowed_domains` or `blocked_domains` in the Messages API.